**Q: What's `tunnel.tokenVersion` in the MCP tunnel chart's values? Should it track the chart version?**

No, it is a rotation trigger rather than a chart version. In the Anthropic Helm chart for MCP tunnels (research preview on Claude Platform), you increment `tunnel.tokenVersion` when you want to rotate the tunnel token. A programmatic-access `values.yaml` might start like this:

```yaml
tunnel:
  tokenVersion: "1"
```

To rotate, bump the value:

```yaml
tunnel:
  tokenVersion: "2"
```

Editing the file changes nothing on its own, since the rotation happens on the next upgrade of the release. The setup component runs again for the rotation and reuses the tunnel ID stored in its Secret, so no second tunnel is created.